**Overriding the encoding `ant` picks for a file**

*Can I tell the Anthropic CLI outright whether a referenced file should go as text or as base64, instead of letting it choose?*

You can. With a plain reference such as `"@./scan.pdf"`, the `ant` CLI encodes a binary file as base64 automatically, so most requests need nothing extra. To set the encoding yourself, use one of two explicit forms: `@file://` forces text, and `@data://` forces base64. These are variants of the `@` file reference, which `ant` expands in a stdin body or a structured flag value such as `--message`. On plain scalar flags, `@` references aren't reliable.